An agent that works on a project on Monday and resumes in a new session on Friday needs a way to carry context between the two. Claude can write what it needs into a `/memories` directory and read it back in the later session. The developer implements the storage backend that holds those contents, because this capability executes client-side. On the Claude API it is the Anthropic-provided memory tool.